For payment work at Mollie, an AI agent has tools named for creating, getting and aggregating. Creation appears in `CreatePayment`, `CreatePaymentForCustomer` and the capture tool `CreateCapture`. The get tools are `GetPayment`, `GetPaymentMethod` and `GetCapture`, and the aggregate tool is `AggregatePayments`. All seven belong to the Mollie MCP server, as shown on the Mollie plugin page in the Claude marketplace.